**Q: Claude Code is dropping some of my skill descriptions and I don't want to remove any skills. Can I give the list more room?**

Yes. The skill listing (the names and descriptions loaded into context) has a character budget that scales at 1% of the model's context window, and you can raise it in two ways.

Set `skillListingBudgetFraction` in your settings. A value of `0.02` means 2%:

```json
{
  "skillListingBudgetFraction": 0.02
}
```

Alternatively, set the `SLASH_COMMAND_TOOL_CHAR_BUDGET` environment variable to a fixed number of characters. Neither option lifts the separate per-skill cap of 1,536 characters on combined `description` and `when_to_use` text.